**How do I install the Sales plugin from Anthropic's knowledge-work-plugins repo?**

Run two commands, in this order. The first adds the GitHub repository anthropics/knowledge-work-plugins as a plugin marketplace, and the second installs the Sales plugin from that marketplace:

```bash
claude plugin marketplace add anthropics/knowledge-work-plugins
claude plugin install sales@knowledge-work-plugins
```

In the install command, `sales` names the plugin and `knowledge-work-plugins`, after the `@`, names the marketplace it comes from. The plugin you get is Anthropic's Sales plugin, which is primarily designed for Cowork, Anthropic's agentic desktop application, and also works in Claude Code.